**Recovering from a changed operator service account**

A Linked billing app's operator service account is the account that its back end uses to bill customers for Claude API usage. After it has been changed, recovery has two parts. First, make sure that the back end authenticates as the new account, which must be a member of the app's default workspace. Second, link again each customer whose OAuth tokens the back end uses. Customers billed only as the operator service account need nothing more. Linked billing is in beta as part of Claude Platform OAuth.